Choosing where Files API contents live on a self-hosted Claude Managed Agents server depends on the deployment. Servers on one host can use `directory`. The other three options, `azure`, `gcs`, and `s3`, work only when the server has `store.backend: postgres`, so a server on `store.backend: memory` can't use them. The chosen value goes in `files.store.backend` (`CMA_FILES__STORE__BACKEND`). Because that setting has no default, a server that leaves it out has no Files API.